Summarizing research papers, running Q&A with user feedback notes and iterating on moderation policies mark the range of work one early customer said it does with Claude. That customer is Midjourney, for which Claude had been "an incredible virtual collaborator." The description was published in Anthropic's announcement of the Claude Enterprise plan on September 10, 2024, and its speaker was Midjourney's Chief of Staff, Caleb Kruse.